**Vocabulary for reading a coordinator's config in Claude Managed Agents**

These terms apply to multiagent sessions in Claude Managed Agents, a beta feature. The Python SDK adds the `managed-agents-2026-04-01` beta header on `client.beta.agents` and `client.beta.sessions` calls.

**Coordinator (lead).** The agent that delegates work. It is created with a `multiagent` argument whose `"type"` is `"multiagent_20261001"`.

**`subagents` and `workflows` blocks.** The two blocks inside `multiagent` in the snippet below. The first governs agents spawned into threads, and the second governs workflow runs, which suit work with many pieces. To restrict either one to the agents you list, with no inline ones, give it this shape:

```python
multiagent={"type": "multiagent_20261001",
            "subagents": {"type": "enabled",
                          "predefined_agents": [reviewer.id, test_writer.id, {"type": "self"}],
                          "inline_agents": {"type": "disabled"}},
            "workflows": {"type": "enabled",
                          "predefined_agents": [reviewer.id],
                          "inline_agents": {"type": "disabled"}}}
```

Here `reviewer` and `test_writer` are agents created earlier.

**Thread.** A context-isolated event stream with its own conversation history. One rostered agent can occupy several threads, so a lead that wants three independent opinions on a code change lists one reviewer and spawns it three times. The reviewer's `description` can invite this: "Spawn several on the same change for independent reviews."

**`self` entry.** The item `{"type": "self"}` in `subagents.predefined_agents`. It lets the lead spawn a copy of itself next to its specialists. The entry is listed under the lead's own name, so the lead's `description` can mention it: "Plans and makes code changes and integrates specialist reports. A copy can be spawned to own one independent change." No agent should be named `self`.

**Shared filesystem.** Every thread works in the same container and sees the same files, but no thread sees another's conversation. A file is therefore how one specialist's result reaches the next, and each task must state which paths to read and which paths to write.